**Handling fast typing and incomplete answers in an MCP client**

Quick typing can produce a burst of suggestion requests, and a server's answer may be missing or only partial. A Model Context Protocol (MCP) client is expected to cope with both: debounce the rapid requests, and deal gracefully with absent or partial results. Where appropriate, it is also expected to cache the results it receives. The 2026-07-28 MCP specification states these three practices as SHOULD-level guidance for clients of the completion feature and its `completion/complete` method.